**Q: Command to wipe the credentials from a Helm MCP tunnel install (Claude Enterprise), and how do I verify it worked?**

List the Secrets with `kubectl -n mcp-tunnel get secrets`, then name each of the install's Secrets in the delete command. This example covers the `mcp-tunnel` Secret and the connect token Secret:

```bash
kubectl -n mcp-tunnel delete secret mcp-tunnel tunnel-connect
kubectl -n mcp-tunnel get pods,secrets
```

Edit the first line so it includes every Secret you found for a token, a certificate authority, or a certificate. The second line is the check: nothing from this install should be listed. Argo CD has one exception, because renewal pods may stay there. Repeat on every install, replacing `mcp-tunnel` with the install's name if it uses another one.